A site reliability engineer has inherited a Slack workspace that someone else configured for Claude before leaving the company. Nobody recorded what was chosen, and he does not want to wipe it out by accident when he starts managing it as code.

The documentation for `anthropic_beta_claude_tag_slack_workspace`, a resource in the Anthropic Terraform provider, gives the order to follow. He imports the workspace into Terraform first and runs a plan, which lets him see what the workspace stores. Each stored setting he wants to keep then goes into the resource's `settings` argument.

The order matters because a first apply clears any stored `enabled`, `instructions`, `model`, `environment_id` or `guest_policy` missing from `settings`. The plan for such an apply does not list those clearings, and a cleared value cannot be restored afterward.